# Troubleshooting Interactive Connectors in Claude

Interactive connectors display live apps, like task boards or dashboards, inside a Claude conversation. Find the symptom that matches yours.

**No interface appears.** Check that the connector is connected and that it is enabled for the conversation you are in. Then start a new conversation and ask a question the connector handles.

**The interface is visible but unresponsive.** Check your internet connection first. Next, refresh the page or restart Claude Desktop. If the issue persists, disconnect the connector and reconnect it from your connectors.

**The side panel or full-site view is missing on a phone.** Interactive connectors work for all users on Claude for iOS/Android, as they do on Claude, Cowork and Claude Desktop. The side panel, full-site views, and opening or pinning from Claude's navigation aren't on Claude Mobile yet. They are rolling out on the web and in Claude Desktop to accounts with the new Claude experience.

**A pin from the web is absent in Claude Desktop.** This is expected, because pins are saved per browser.

**Pinning isn't offered.** The normal route is to hover over the library in the sidebar, click "+" and select "Pin to sidebar." Some Free accounts lack the "+," and health and banking apps can't be pinned yet.

**You want the interactive views turned off.** Individual users can disable specific connector tools through the "Search and tools" menu in the conversation. Team and Enterprise users ask their organization owner, who can disable the tool calls that render interactive connectors in Organization settings > Connectors. The connector and its text-based tools keep working normally afterward.